Minting the environment key in the Console is the only manual step when setting up the four Claude Managed Agents self-hosted poller demos in Anthropic's claude-quickstarts repository. Everything else is defined in files: `agents/` holds the agent, `environments/` holds the environment that the key is minted for, and `memory_stores/` holds the memory store in `docker-memory/`. One command turns these files into resources, saves the IDs to `claude-lock.json` for the scripts, and updates those resources on a later run after an edit. That command is `ant apply .`.